`userIdentity.invokedBy` is the AWS CloudTrail field to read when reviewing calls on a customer-managed key used with Enterprise Frontier Safeguards (beta) on Claude Platform on AWS. For every call that did not come from your team, the field should hold `aws-external-anthropic.amazonaws.com`. That value is the AWS service principal your key policy allows. Finding a different caller is grounds to contact your Anthropic account team.